Savings rate, coverage, utilization, expiring commitments and prioritized next actions together make up a per-cloud view of how a commitment portfolio is doing. Someone who holds commitments such as Reserved Instances, Savings Plans or Committed Use Discounts can request that view from Claude. The capability comes from the Archera connector, which links Claude to AWS, Azure and Google Cloud portfolios.